**My downstream code breaks on plain-text replies and also on malformed arguments. Can the Claude API rule out both?**

Yes, by pairing two settings. Set the `tool_choice` type to `any`, so that Claude must call one of your tools. Then turn on strict tool use by putting `strict: true` on your tool definitions. The combination guarantees a tool call and inputs that match your schema.

It only works on a model that accepts forced tool use, for example Claude Opus 5 (`claude-opus-5`). Claude Fable 5.2 and 5.1, Mythos 5.2 and 5.1, Opus 5.6 and 5.5, and Sonnet 5.6 and 5.5 return a 400 error for `any` regardless of thinking settings. On accepting models, `any` works with adaptive thinking and returns an error with manual extended thinking (`thinking: {type: "enabled"}`).